Anthropic Human Review stays off for every workspace on Enterprise Frontier Safeguards (EFS), the beta Zero Data Retention offering for eligible organizations using Claude's most capable models. Safety Cases, the flagged cases found by automated safety monitoring, therefore go to the customer's own team for review. The default option, Anthropic managed, works differently: a small, specialized team at Anthropic or the customer's team reviews them, and Enterprise Data Controls covers that choice.